# Self-Check: Message Batches with the Anthropic Rust SDK

A Message Batch is a group of message requests submitted to the Claude API together and read back after the batch ends. Try each question before reading its answer.

**1. Which expression opens the Message Batches API, and what can you call on it?**

```rust
let batches = client.messages().batches();
```

The handle has the async methods `create`, `retrieve`, `results` and `cancel`, each followed by `.await?` in typical code.

**2. You notice a typo in every prompt just after submitting. Which call stops the batch?**

```rust
batches.cancel(&batch.id).await?;
```

The method takes a reference to the batch's ID.

**3. Your polling loop pauses with `tokio::time::sleep(std::time::Duration::from_secs(60)).await`. What must the project enable?**

It needs the `time` feature of Tokio. Running `cargo add tokio --features time` adds it.

**4. True or false: the third result line belongs to the third request submitted.**

False. Lines can come back in any order. Each request was given a caller-chosen `custom_id` when it was built, and `line.custom_id` is the way to connect a result to its request.

**5. A line's `result` matches `MessageBatchResult::Errored(result)`. How do you learn what kind of error it was?**

```rust
MessageBatchResult::Errored(result) => {
    eprintln!("{:?}", anthropic::ErrorEvent::from(&result.error).kind());
}
```

A reference to `result.error` is turned into an `anthropic::ErrorEvent`, whose `kind()` method gives the answer. Logging the line's `custom_id` next to it shows which request failed.